**Q: What comes back when I POST to `/v1/messages/batches`? Claude's answers?**

No, you get an object describing the batch. The beta Create a Message Batch endpoint returns a `BetaMessageBatch` with these fields:

- `type`, which is always `"message_batch"`
- `id`, the unique identifier
- `created_at` and `expires_at`, both datetimes
- `ended_at`, `cancel_initiated_at` and `archived_at`, each a datetime or null
- `processing_status`, the processing state of the batch
- `request_counts`, a tally of requests by status
- `results_url`, a URL or null

A batch begins processing as soon as it is created and can take up to 24 hours. The results of its requests are in the `.jsonl` file at `results_url`, which is specified only once processing ends.